**Revoking credentials on the wrong tunnel** is step 3 of the cleanup after correcting a Claude Enterprise MCP tunnel domain or ID, needed only when another tunnel was involved. An Owner opens the wrong tunnel's page in claude.ai and revokes the tokens that the corrected install and its added hosts used there. The Owner also revokes the certificate authority (CA) with the corrected install's fingerprint, unless you are keeping it. On research preview tunnels, this applies from release 3.0.0.